**Is there a switch that limits Claude to a single browser action per turn?**

There is: set `disable_parallel_tool_use` to `true` inside the `tool_choice` parameter of your Messages API request. With that setting, a request that uses the browser use tool (`browser_toolset_20260801`) gets back at most one member call per turn, where a member is an individual browser action such as `left_click` or `type`.

The option exists for executors that can run only one call per round trip. You pay for it in extra round trips: a click, a typed query, and an Enter keypress that could have arrived together as one batch now take three turns. Without the setting, iterate over every `tool_use` block, since a turn can contain several.